Claude profile content is checked by Anthropic against its rules. The checks cover names, bios, links, photos, and collection names. If you see a message that something can't be shown on your profile, try something different. If you think the message is a mistake, contact support. Claude profiles, where people can share artifacts they've made, are in beta on Ultra plans.